**Getting permissions for an app from a different organization**

A user who belongs to more than one Claude organization may find that an installed artifact app (beta) can't obtain app permissions or full access. This happens when the app is owned by one of the user's other organizations, and the fix has two steps: select the owning organization, then reinstall the app. Any app permissions granted before may remain in place until the app's next version arrives.